Look for `input_transformations` next to `usage`, at the top level of a Claude Messages API response body. This array is the API's contract for reporting `thinking` blocks that you sent back from earlier turns and that were dropped or failed a preserved-thinking check. That check ties each block's `signature` to the conversation that produced it. The feature is in beta, so the request must carry this header:

```http
anthropic-beta: thinking-binding-controls-2026-08-01
```

With the header, every response from a thinking-capable model includes the array, even when there is nothing to report.